**For Zoom's Electron Meeting SDK, I authenticate first and then initialize the SDK, right?**

No, the Zoom plugin for Claude recommends the reverse order. In its Electron Meeting SDK lifecycle, the first step is initializing the SDK wrapper, described as the `zoom_sdk` level init. Authentication comes second: the app presents an SDK JWT (a JSON Web Token) through the auth service. Joining or starting a meeting happens later, as step four, after meeting parameters and settings controllers have been configured, and it goes through the meeting service. So two different services are involved: the auth service handles the SDK JWT, and the meeting service handles the join or start.